**One report, three places to read it**

Whether the Claude API discarded any of your thinking blocks, or passed an invalid one along, is reported in a location that depends on how the response arrives. A non-streamed response has the report next to `usage`. A streamed one has it inside the `message_start` event's `message`. If a fallback happened mid-stream, trust the copy in the final `message_delta` event instead. An empty array means nothing was dropped and nothing invalid got through. The report is `input_transformations`, available on models that support thinking, `claude-opus-5-5` among them, when the request carries the beta header `thinking-binding-controls-2026-08-01`.